A paralegal is asked by someone in another department to forward the issues memo built from the seller's deal documents. Before sending, he reads the top of the memo. Memos from the diligence-issue-extraction skill in Anthropic's claude-for-legal corporate-legal plugin open with a work-product header that differs by the user's role. A notice about virtual data room (VDR) materials follows it: "This output is derived from VDR materials that are privileged, confidential, or both. It inherits the source's privilege and confidentiality status — distribution beyond the privilege circle can waive privilege." The notice goes on to say that the memo should be stored with the matter's privileged files and that distribution decisions should be made deliberately. Forwarding it is therefore a decision to weigh, and the memo should be filed with the privileged materials.